**Q: We never set `disableWslSessions`, so WSL sessions in Claude Desktop should be allowed on our managed Windows devices, right? Users say they're blocked.**

Leaving it unset does not allow them. Claude Desktop v4.23118.0 (2026-11-05) added `disableWslSessions` for third-party deployments to block Code sessions inside WSL. When the key is unset, WSL sessions stay blocked on managed devices, which is what your users are hitting. Only a machine-wide `false` allows them. The key works in an MDM (device management) profile only, so set it to `false` there, machine-wide, if you want Code sessions inside WSL.